The `matters/` folder in the Litigation Counsel Plugin (`litigation-legal` in the anthropics/claude-for-legal GitHub repository) holds the portfolio of legal matters that in-house counsel manage. It is organized in two layers. The first is `_log.yaml`, the ledger. The second is one folder per matter, named with that matter's slug (its short identifier), which carries the detail for that matter.

```
matters/
├── _log.yaml
├── _README.md
└── [matter-slug]/
```